To let Claude reach a CRM that accepts JWT-based OAuth, read the RSA key from disk and store it on the Claude Tag Bundle along with the exchange settings. With Anthropic's Python SDK and the Claude Tag API (beta, Claude Enterprise organizations only), that is an `oauth2_jwt_bearer` credential made by `credentials.create`, with the Bundle's ID passed positionally ahead of the keyword arguments:

```python
from pathlib import Path
import anthropic

client = anthropic.Anthropic()
bundle_id = "capp_011CZkZjLP1cWxj5EtMmdgbq"

credential = client.beta.organization.claude_tag.bundles.credentials.create(
    bundle_id,
    display_name="Customer records",
    allowed_hosts=["crm.example.com"],
    auth={
        "type": "oauth2_jwt_bearer",
        "private_key": Path("private-key.pem").read_text(),
        "token_endpoint": "https://login.example.com/oauth2/token",
        "issuer": "crm-client",
        "audience": "https://login.example.com",
    },
)
```

Afterward, `credential.id` identifies the new credential.